Every Monday, postdoc Kwame retypes a paragraph about his protein-folding project into a new chat, skims journal alerts by hand, and wonders whether the latest model release matters to him. The Claude Academy course AI Fluency for Scientists (beta) has learners build three things that match those chores. The first is a workspace where Claude already knows the learner's research, so the explaining stops. The second is an agent that finds the new papers in the learner's field and reports every week. The third is a five-task benchmark that shows whether a new model is better at the learner's own work. Kwame would build these over the course's 40 lessons, which take about 3 hours and require no AI experience.